Claude for Sheets has a template workbook provided by Anthropic, and making a copy of that workbook is the quick way to get started. This starting point appeared in the Claude documentation used as the knowledge base for the Claude Cookbook guide "Retrieval augmented generation", published July 2, 2024. In the guide's recorded evaluation, the Claude 3.5 Sonnet judge identified copying the template as the key piece of information that an answer on the topic had to include.